**Q: I wrote one skill that teaches Claude our reporting workflow. Where do I submit just that skill to the Claude directory?**

There's no submission path for a skill by itself, because the Claude directory doesn't accept standalone skills. Skills get into the directory by being packaged in a plugin, which is the bundle developers build for people who use Claude. Put your reporting skill in a plugin and submit the plugin. You don't need to add anything else to qualify, since a Claude plugin that contains only skills is complete without an MCP connector, commands, or agents.